A mapping vendor ships ready-made tool definitions, and its geocoding tool contains this line:

```json
"allowed_callers": ["code_execution_20260521"]
```

A food-truck route planner wants to adopt the definition, but its requests declare the `code_execution_20260120` version of the code execution tool. The developer plans to fork the vendor's file just to make the dates match.

No fork is needed. `allowed_callers` lists who may invoke a tool, and the Claude API accepts both `"code_execution_20260120"` and `"code_execution_20260521"` there as interchangeable values. A request using either of those code execution tool versions satisfies a tool that lists either caller. The planner's request works with the vendor's line as written, and a tool naming `"code_execution_20260120"` works equally in a request that uses `code_execution_20260521`. Response blocks tag the caller as `code_execution_20260120` in both cases.